A tutoring business owner with no technical background wants to understand what she is approving when Claude turns on access to her email. A confirmation naming `GoogleMailV2CLIAPI` would tell her little. The build-connector skill in Anthropic's small-business plugin addresses this in how it switches on a Zapier action.

Claude calls `enable_zapier_action` with three things: the `selected_api`, which is the app identifier returned by `discover_zapier_actions`; the specific action chosen earlier from the approved scope; and `app_display_name`. The last one is included so that confirmations read as "Gmail" and never as a raw API ID. The skill follows each enable call by reading back what was actually switched on and disabling whatever the scope didn't name.